A fitness-coaching startup has chosen Claude Platform on AWS. Its backend developer sees "AWS" in the name, installs the Bedrock dependencies out of habit, and then wonders where the workspace ID should go.

Claude Platform on AWS has its own client in the Anthropic Python SDK, separate from the Amazon Bedrock clients. The class is `AnthropicAWS`, it is in beta, and its dependencies come from the `aws` extra:

```bash
pip install "anthropic[aws]"
```

The workspace ID can be supplied in two ways. One is the `workspace_id` constructor argument, shown here with a placeholder value:

```python
from anthropic import AnthropicAWS

client = AnthropicAWS(workspace_id="your-workspace-id")
```

The other is the `ANTHROPIC_AWS_WORKSPACE_ID` environment variable, which suits the startup if it wants to set the value in its deployment configuration and keep it out of the code.